**As I understand it, once self-hosted Claude Managed Agents points at a secret manager, the database contains no credential secrets anymore. Correct?**

Only if you stored none before the change. A configured secret manager affects new vault credentials: for each one created afterward, the server keeps the secret in the secret manager instead of in the database. Secrets that the server stored earlier stay in the database.

Suppose you created three vault credentials, then configured a secret manager, then created a fourth. The fourth credential's secret is in the secret manager, and the first three secrets are still in your database. Treat the database as holding secrets for as long as those older ones are in it.